The agent toolset, meaning the built-in tools that Claude uses on its own in a Claude Managed Agents session, is a beta feature everywhere it is offered. That holds on the Claude API, on Claude Platform on AWS and on Amazon Bedrock. It also holds for every model, so `claude-haiku-5-5` and `claude-opus-5-6` get the toolset with the same status. Amazon Bedrock additionally lacks the `web_fetch` and `web_search` tools.